**Q: Someone pasted a link to a huge documentation page into my Claude app and the token count jumped. Is there a guardrail for how much web fetch pulls in?**

Use the `max_content_tokens` parameter of the web fetch tool, the tool that retrieves full webpage and PDF content for Claude. It exists to protect against inadvertently fetching large content that would use up excessive tokens. Choose a limit that suits your use case and your budget.

In the Messages API the parameter goes on the `web_fetch` tool definition inside `tools`. In Managed Agents it goes on the agent toolset's `web_fetch` entry. When picking a value, it helps to know that an average 10 kB webpage takes roughly 2,500 tokens, while a large 100 kB documentation page takes roughly 25,000.